**We've decided our offerings are non-promptable. Are we done with the ZDR paperwork?**

*Nobody outside our company can direct or prompt Claude in our product, so I closed the ticket for the Platform Zero Data Retention terms.*

Reopen it for now, because your own conclusion doesn't settle this. After you classify each offering in your product, your Anthropic account team has to confirm that you have only non-promptable offerings. With that confirmation, you don't need the terms for those offerings.

Three questions remain even then, and they also go to the account team:

- How does the check of end customers' eligibility for zero data retention apply to you?
- How should you separate traffic?
- How many user profiles do you need?